An inventory-forecasting company has keys named "test2" and "prod-new", and nobody can say from the names whether a key stands for a person or an automated job. Its developer has been guessing by asking around in chat.

Each API key returned by the Claude Admin API has a `principal` field, which gives the identity that the key acts as. It takes one of three forms:

* A personal key has `{"type": "user_actor", "user_id": "user_..."}`.
* A service account key has `{"type": "service_account_actor", "service_account_id": "svac_..."}`. Service accounts are non-human identities.
* A workspace key has `null`.

The developer lists keys with `client.organization.api_keys.list` in the Python SDK and groups them by `principal`. The `user_id` or `service_account_id` identifies the account behind a key, and a `null` value marks a workspace key.